**Automation candidates identified. What next, per the Founder's Playbook?**

Design the workflow logic for each one. Anthropic's Founder's Playbook tells Launch stage founders to take this step with Claude Cowork after the audit of their operational load is complete. The automation candidates are the tasks that the audit marked as fully automatable. For these, the design answers four questions: what triggers the workflow, what its decision rules are, what the output looks like, and where that output goes when it's done. The order matters in the playbook's advice, since the audit comes first and supplies the list of workflows to design.